**Q: I want to spin up an `experimental-ext-` repo for an MCP idea as a solo side project and publish a package from it. Any rules I should know?**

Two ground rules affect that plan. First, an experimental extension to the Model Context Protocol can't stand alone: each one has to be associated with a Working Group or an Interest Group, so you need that connection.

Second, the experimental status has to be obvious. A repository with the `experimental-ext-` prefix must say clearly that it is experimental, and the README is one suitable place to do so. A README notice does not cover your package, though. Any package you publish needs a name that signals its experimental status as well.